**Why is there a `token_wo_version` next to `token_wo`?**

*Terraform normally diffs values by itself, so a separate version argument on `anthropic_beta_vault_credential` looks redundant to me. Can I ignore it?*

Not if you ever need to replace the secret. In the Anthropic Terraform provider, `token_wo` is write-only: Terraform passes it to the API and never records it in state or plans. The API never returns secrets either. As a result, Terraform can't detect that a write-only value has changed.

The companion argument is how you signal the change. Every write-only argument has one, named with a `_wo_version` ending. After you rotate a secret, supply the new value and change the matching `_wo_version`, such as `token_wo_version`, so that the new value is sent.